A developer joining a factory's software team wants to see a complete bid-to-decision flow filled in with realistic values before she reads the field tables.

The supplier-bid contract in Anthropic's claude-for-manufacturing plugin has a worked example in YAML, using made-up companies and sample data. It covers black oxide for PN-4471-B Rev 2, sourced because quote EH-RFQ-0912 needs it. Three records appear in order. Example Finishing's bid is conforming and misses nothing. Example Metalworks' bid is off-format, with null unit prices, a populated `fields_missing` list and a restatement request drafted. The selection record then awards the conforming bid without raising a purchase order. These excerpts show key fields:

```yaml
supplier_name: "Example Finishing"
conformance: conforming
fields_missing: []
restatement_requested: false
---
supplier_name: "Example Metalworks"
conformance: off_format
restatement_requested: true
---
decision: award
po_raised: false
```

The off-format bid's `fields_missing` list includes "currency", "minimum order quantity" and "price validity".